An engineering leader may need to answer questions like these: Is Claude Code changing how fast we ship? Which teams benefit most? What should each project be charged? Do the numbers support a wider rollout? Each is a reporting job, covering velocity dashboards for executives, adoption monitoring, cost allocation, productivity trends for people and teams, and an internal ROI case. For an organization whose Claude Code usage runs on the Claude API, the programmatic data source for this work is the Claude Code Analytics API, an Admin API endpoint serving metrics aggregated by day.